Dana leads a team that hands research and review chores to helper agents inside Claude Code. She has been timing them by watching the terminal, and she wants a proper report on which kinds of helper run longest and call the most tools.

These helpers are subagents, and Claude Code logs the OpenTelemetry event `claude_code.subagent_completed` (`event.name` `"subagent_completed"`) when one finishes and returns its result to the conversation that started it. The event is suited to rolling up tool use and run time by subagent type. Dana groups by `agent_type`, then aggregates `total_tool_uses` and `duration_ms`.

She should not build a token or spending column from it. The event's `total_tokens` covers only the subagent's final request. Token and cost rollups come from Claude Code's token counter and cost counter metrics, filtered to `query_source` `"subagent"`.